Tomasz has scrolled through the Python SDK's methods twice, looking for the call that launches a parallel batch. His patent-search tool needs 200 filings summarized, and he expected to upload a job definition and trigger it from code.

No such call exists. With dynamic workflows in Claude Managed Agents (beta), the agent writes the workflow itself and decides whether to start a run. His part is to create an agent with workflows enabled, say in its `system` prompt when a run is called for, and describe the work in a `user.message` sent to the session.

```python
agent = client.beta.agents.create(
    name="Patent Summarizer",
    model="claude-opus-5-6",
    system="You summarize patent filings. When you're asked to summarize more than a few filings, start a workflow run that reads them in parallel and combines the findings. Summarize one or two filings yourself, without a run.",
    multiagent={"type": "multiagent_20261001", "workflows": {"type": "enabled"}},
)
```

The `user.message` then states the task in plain language, such as which filings to summarize.